**How three deployment choices constrain each other in Claude in Microsoft Foundry**

A deployment in Microsoft Foundry is a Claude model instance that an application calls through the API. Configuring one settles three things: the model, the hosting option (where the Anthropic-operated service runs inference) and the deployment type. Fixing any one of them can narrow the other two.

*Fix the deployment type first.* Foundry resources offer Claude in two types. Global Standard leaves both hosting options open. US Data Zone Standard exists only with Hosted on Azure, so picking it also limits the model to the Azure-hosted set.

*Fix the model first.* Hosted on Anthropic carries every Claude model available on Microsoft Foundry, while Hosted on Azure carries some Opus, Sonnet, and Haiku models. A model that is hosted only on Anthropic therefore forces Hosted on Anthropic, and that in turn forces Global Standard.

*Fix a feature first.* Some features are available only when hosted on Anthropic. A workload that depends on one ends up in the same place: Hosted on Anthropic, with Global Standard as its only type.

*Fix nothing.* With no such dependency, Hosted on Azure is the recommendation for most workloads, and it keeps both deployment types available.

One combination cannot be configured: an Anthropic-only model or feature together with US Data Zone Standard. A team that wants both has to give up one of them for that deployment.

Both deployment types are billed in Claude Consumption Units through the Azure Marketplace, and the customer manages those costs in its Azure subscription.